Priya inherited a Claude Desktop on 3P (third-party) MDM profile from a colleague and found a key starting with `cowork` that didn't match the name in her newer templates. She wondered whether one of them was a typo. Neither is: Claude Desktop 19.28495.0 gave six managed-configuration keys new names, and each pair below refers to the same setting.

| Current key | Earlier name |
| - | - |
| `allowedEgressHosts` | `coworkEgressAllowedHosts` |
| `taskSessionRetentionDays` | `coworkSessionRetentionDays` |
| `workspaceVmDiskSizeGB` | `coworkVmDiskSizeGB` |
| `workspaceVmIpv6Enabled` | `coworkVmIpv6Enabled` |
| `workspaceVmEdrPackagePath` | `coworkEDRIntegration` |
| `workspaceVmEdrVendorId` | `coworkEDRIntegrationVendor` |

Versions before 19.28495.0 need the name in the right-hand column, while later versions read both. Priya can therefore leave the inherited profile as it is. The last two pairs are the hardest to match by eye, because their names differ by more than the prefix.